To reject tokens from other organizations, a system connected to Claude Tag can list the exact subjects of its own agents, which is the tightest option. At the least, it must require that the subject begin with `wimse://identity.anthropic.com/org/<your organization ID>/agent/`, with the `/agent/` part kept. Pinning `iss` and `tenant` is an alternative for gateways, authorization servers, and Google Cloud attribute conditions, as the organization ID also appears in `tenant`. That required opening string is called the **Subject prefix** in Federated agent access.